**Q: Are plugins for Claude Cowork strictly build-it-yourself? I assumed I'd have to assemble everything from zero.**

They aren't. Anthropic publishes ready-made plugins for common roles, including Sales, Product, Legal and Operations. A plugin is a bundle of skills and connectors, and each ready-made one pairs the connectors that the role relies on with skills for that role's core workflows. The Operations plugin, for instance, combines Jira, Asana and Notion with skills for work like vendor reviews and capacity planning. Check the ready-made options first, either by browsing or by asking Claude to find plugins for your role. Building a plugin from scratch is the route for when the ready-made plugins don't have what you need.